On a Max, Ultra or Pro plan, a shared Claude Code session may be opened by any person who holds the link and is signed in to claude.ai. A forwarded link can therefore reach readers the sharer never chose. The visibility setting that produces this behavior is called **Public**, and the alternative on these plans is **Private**.